**All my tax returns and account statements are saved in one folder on my computer. Do I really have to attach each file separately?**

No. When your financial documents are already on your computer, Claude Desktop can read them straight from a folder, which saves you from uploading the files one by one.

For a financial plan analysis with Claude Opus 5.5, the folder should hold the required documents: tax returns, investment account statements, Social Security benefit estimates and a monthly expense breakdown. The more complete the set, the more connections Claude Opus 5.5 can find across your tax situation, investment accounts and benefit estimates.